`"stop_sequence"` is the `stop_reason` that the Claude Messages API returns when the model generated one of the custom `stop_sequences` from the request. A separate response field, also named `stop_sequence`, tells which custom sequence it was. That field is a string or null, and it is a non-null string when one of the custom stop sequences was generated.

```json
{
  "stop_reason": "stop_sequence",
  "stop_sequence": "END"
}
```